**Getting a new subagent's thread id as soon as it exists**

Per-thread endpoints in Claude Managed Agents (beta), such as `GET /v1/sessions/{sid}/threads/{tid}/events`, need a thread id. A client reading the session stream of a multiagent session learns that id at creation time, in the `session_thread_id` field, together with `agent_name`. The same payload says where the thread came from: `workflow_run_id` is `null` unless a dynamic workflow run owns the thread, in which case it holds that run's id. All three values arrive in the `session.thread_created` event.